**If I let a host app's settings merge with our admin policy, they can only make Claude Code stricter, right?**

No. A host application that launches Claude Code, such as Claude Desktop, an IDE extension or an Agent SDK app, passes what Claude Code calls parent settings. You merge them with your policy by setting this in the highest-priority managed source:

```json
{
  "parentSettingsBehavior": "merge"
}
```

Claude Code filters parent settings, yet some keys that pass the filter can grant access. Unless you also set the `allowManaged*Only` locks, such as `allowManagedPermissionRulesOnly`, the host's permission allow rules and sandbox allowlists apply. The locks also leave some keys uncovered, `availableModels` among them, so setting them doesn't close off everything a host can supply.